A computer science teaching assistant named Tomás has been asked by students what they actually type once a git helper is installed. He wants a short list he can put on a slide.

For the Commit Commands plugin, from the Claude marketplace on claude.com, the list has three entries. Each is a slash command, meaning a word typed after a forward slash:

```
/commit
/commit-push-pr
/clean_gone
```

The first stages changes and commits them with an AI-generated message. The second commits, pushes to a feature branch and opens a pull request in one step. The third removes local branches that were deleted from the remote repository. Tomás adds a note that the spelling differs between them: `/commit-push-pr` uses hyphens, while `/clean_gone` uses an underscore.